Edits to the secrets file or to a setting of the self-hosted Agent Proxy for Claude Code need a proxy restart, while a new `file:` value applies with no restart. That matters when you work through a four-step check: begin with whether `SELF_HOSTED_AGENT_PROXY_SECRETS_FILE` is set, next whether the secrets file contains the id, then whether the value exists and isn't empty, and last whether `allowed_hosts` includes the host. Follow that sequence whenever the proxy refuses a request that uses a secret reference.